Three Netlify jobs a user can bring to Claude in Claude Code are adding caching headers and CDN purging to API routes, deploying a site through the Netlify CLI while setting up its environment variables, and sending AI requests by way of the Netlify AI Gateway. Each is suggested as an example prompt on the Claude plugin marketplace, in the listing for the Netlify Skills plugin.